**I normally let exceptions bubble up and crash fast. Any reason not to do that when a tool throws inside my Claude async-tools loop?**

There is one. In a Messages API loop with async tools, where slow calls get a `"running"` result first and a final one later, tools may run before Claude's response has been stored in `messages`. Exiting then loses that response and any late results you have just collected from earlier calls. Turn the error into a failed result. In this Python code, `first_result` is your function that runs or starts a tool:

```python
try:
    first_results.append(first_result(call.name, call.id, call.input))
except Exception as error:
    first_results.append({"type": "tool_result", "tool_use_id": call.id,
                          "content": f"{type(error).__name__}: {error}", "status": "failed"})
```

Treat a missing input ("Missing input: package") and an unknown tool name the same way, with `"status": "failed"`.